A senior estimator disagrees with the advice to pass on a job from a long-standing customer and wants to price it anyway. He asks whether the advice locks him out.

It does not. In the intake form contract of the claude-for-manufacturing plugin, a `recommendation` of `no_bid` does not block the `quote-build` skill, because it is a recommendation and not a decision. Quoting proceeds if the estimator says to.

A mixed inquiry follows a related rule. When `recommendation` is `partial`, `quote-build` reads `line_recommendation` on each line and quotes the lines whose decision is not `declined`. Each line item carries both values, as in the contract's worked example:

```yaml
    line_recommendation: bid
    line_bid_decision: draft
```